With an Account ID, Client ID and Client Secret in hand, a junior backend developer still does not know how to turn them into something Zoom's API will accept. The Zoom plugin for Claude shows the request in its guide "Backend Automation with Server-to-Server OAuth". The service sends a POST to `https://zoom.us/oauth/token`. The body sets the grant type to `account_credentials` and appends the Account ID, while a Basic authorization header carries the base64 encoding of the Client ID and Client Secret joined by a colon:

```javascript
const response = await axios.post(
  'https://zoom.us/oauth/token',
  'grant_type=account_credentials&account_id=' + ACCOUNT_ID,
  {
    headers: {
      'Authorization': 'Basic ' + Buffer.from(`${CLIENT_ID}:${CLIENT_SECRET}`).toString('base64')
    }
  }
);
```

The response data includes `access_token`, the token itself, and `expires_in`, which the guide's code uses to set how long the token stays cached.